**I've been treating a Claude Managed Agents session as one request in, one answer out. Once the agent starts, am I just stuck waiting?**

No. Claude Managed Agents (in beta) communicates through events, and your application stays involved while the session runs. It does three things. It opens the session event stream to follow the session. It sends events of its own to direct the agent, which includes interrupting or redirecting it mid-run. And when the session pauses for input, it answers. If an agent that is refactoring your code heads the wrong way, you don't have to sit through the rest of the run, because you can send an event to steer it.